# How the Claude Code native installer decides which version to install

The native installer for Claude Code takes one optional argument. That argument is either a release channel, `latest` or `stable`, or an exact version number. A release channel is the stream of releases an installation follows: `latest` delivers new features as soon as they are released, and `stable` delivers a version that is typically about one week old and skips releases with major regressions.

With no argument, the installer installs the latest version. The plain command depends on the shell:

```bash
# macOS, Linux, WSL
curl -fsSL https://claude.ai/install.sh | bash
```

```powershell
# Windows PowerShell
irm https://claude.ai/install.ps1 | iex
```

```batch
curl -fsSL https://claude.ai/install.cmd -o install.cmd && install.cmd && del install.cmd
```

The third command is for Windows CMD.

On macOS, Linux, and WSL the script reaches `bash` through a pipe, and the argument goes after `bash -s`. The first line below installs the stable version, and the second installs release 2.1.89:

```bash
curl -fsSL https://claude.ai/install.sh | bash -s stable
curl -fsSL https://claude.ai/install.sh | bash -s 2.1.89
```

A channel chosen at install time lasts beyond the install itself, because it becomes the default channel for auto-updates. Someone who installs with `stable` keeps receiving stable releases afterward, and someone who installs with `latest` keeps receiving each release as it ships.

After installing a specific version number, run `claude --version` to confirm the result. The command prints exactly the version that was passed to the installer, so the 2.1.89 command above produces `2.1.89 (Claude Code)`.